**Q: How do I stop Claude Code from adding attribution to commits and PRs? I've seen both `attribution` and `includeGitInstructions` mentioned. Which one?**

They control different things. Claude Code adds some context to the conversation on its own, and each setting covers one part of it:

- `attribution` changes or removes the commit and pull request attribution lines.
- `includeGitInstructions`, when set to `false`, removes Claude Code's built-in commit and pull request instructions.

For your goal of dropping or rewording the attribution lines, set `attribution`. Set `includeGitInstructions` to `false` when you want Claude Code's built-in instructions for commits and pull requests taken out.